"Your Personal AI Use Policy" is an exercise in Claude Academy's AI Fluency for Creative Work course that assembles everything the learner has built into one living policy. The learner decides the role AI plays across their modes of work, sets disclosure commitments by audience, and names the triggers that will prompt a revisit. The policy is then stress-tested against three real situations and signed.